**Is testing an Agent Skill by itself sufficient before prod?**

It covers only half of the test step. Evaluate each Agent Skill in two setups: in isolation, with the Skill alone, and alongside your existing Skills, which is called coexistence testing. Before approving it for production, verify three things: triggering accuracy (it activates for the right queries and no others), output quality, and the absence of regressions across your active Skill set. The second setup matters because a new Skill can degrade others, for example when a description that is too broad takes triggers away from Skills already deployed.